**Handoff memo: taking the Claude support prototype beyond Python**

To the team inheriting the chatbot: our production stack is not Python, so this memo separates what carries over from what needs more work.

*The prototype.* It has a `ChatBot` class that wraps the Anthropic Python SDK and a chat interface built with Streamlit. The interface is a `main()` function in `app.py`, and this command starts it:

```bash
streamlit run app.py
```

*What ports.* Streamlit is a Python framework, which makes the interface Python only. `ChatBot` is the portable piece and can be rewritten in any language. Its two main methods call the Claude API to generate a message and process each incoming user input.

*What is not finished.* A working demo does not show that the prompts are production ready, since prompts often need testing and optimization first. Determine readiness with a systematic evaluation that combines quantitative and qualitative methods. Build a strong empirical evaluation on our defined success criteria, because it is what allows the prompts to be optimized.

*What to watch as content grows.* Placing large amounts of static and dynamic context in the prompt can raise costs, slow responses and run into context window limits. If that happens, consider Retrieval Augmented Generation (RAG), which retrieves only the information relevant to each query and can improve performance and efficiency.

*What to add next.* The prototype has one tool, which calculates an insurance quote. With tool use, Claude requests an action and our application performs it. Further tools could look up customer information, fetch order details and cancel orders for the customer, so that Claude's responses include live data and the experience is more personalized and efficient.